The support window in Kofi's Android app opens normally, yet his code is never told when a conversation ends, so the home screen keeps showing it as active. He freelances for a small utility company and has little time to hunt. The fast decision tree in the Zoom plugin's Contact Center Android runbook, from Anthropic's knowledge-work-plugins repository, gives two causes for missing events in a Zoom Contact Center integration: the listener was registered too late, or it was detached unexpectedly.

To rule out the first cause, Kofi confirms that he gets the channel service and registers listeners before taking actions, as the runbook's lifecycle order requires. For the second, he looks for code that removes the listener early. One of the runbook's quick probes then verifies the fix: callbacks fire on switch and end events without stale state.